To save money, a solo developer put the site for her wedding-speech writer on a subdomain handed out by her hosting provider. She now wants planners' organizations to link to the app and be charged by Anthropic for their requests. That is Linked billing, part of the Claude Platform OAuth beta, and opening it beyond test users means publishing the app.

Her current address won't qualify, because a hosting service's shared domain isn't accepted for the homepage. She needs a domain of her own. She must also be able to change its DNS records, since publishing can ask for a record that proves control. The exception is a domain that her organization has already proven, where DNS access isn't needed again.

Once the site has moved, she enters the new homepage in the Claude Console, either on the app's **Appearance** tab or in the checklist's **Prove your domain** step.